After a quarterly training session on Zoom, a learning coordinator wants to know who attended, what people asked and how they voted. In the Zoom Meetings API, data about finished meetings sits under `/past_meetings/{meetingId}`. The meetings inventory in the partner-built Zoom plugin for Claude (`anthropics/knowledge-work-plugins`) lists these `GET` operations:

```
GET /past_meetings/{meetingId}               pastMeetingDetails
GET /past_meetings/{meetingId}/instances     pastMeetings
GET /past_meetings/{meetingId}/participants  pastMeetingParticipants
GET /past_meetings/{meetingId}/qa            listPastMeetingQA
GET /past_meetings/{meetingId}/polls         listPastMeetingPolls
```

Attendance comes from `/participants`, the questions and answers from `/qa`, and poll results from `/polls`. The bare path returns the past meeting's details, and `/instances` lists past meeting instances. Each path is appended to `https://api.zoom.us/v2`. Scope names are defined per operation, and the Zoom API Hub page for each one gives the exact scopes.